The error `Budget limit reached` appears in Claude Code v2.1.217 or later when spawning a subagent fails because spend has reached the run's cap. At that point Claude Code also stops any background subagents still in progress. The cap comes from `--max-budget-usd`, a CLI flag for print mode only that limits estimated spend on API calls:

```bash
claude -p --max-budget-usd 5.00 "query"
```

Earlier runs of the same conversation do not use up the amount: totals restored through `--resume` or `--continue` are excluded from it.